Spotting the early-warning signal before the damage lands is the stated purpose of one plugin in the Claude marketplace. Its listing says that a user who asks to have the Lookout take a look gets back a review with a plain verdict. The plugin described this way is What If the Lookout Built This, credited to Lex from SigmaStudioz.